Amazon Bedrock, Amazon Bedrock (bedrock-runtime), Claude Models on Google Cloud (Google managed), and Microsoft Foundry list a single API for Anthropic SDK OpenTelemetry tracing: the Messages API. SDK tracing is the feature in which the SDK emits a span for each request it sends, and on these four platforms it works for Messages API requests with all models. Managed Agents does not appear among their supported APIs for this feature.